Printing every rate limit that applies to a Claude workspace, labeled as overridden or inherited, takes one Python SDK call and no manual paging, because iteration pulls additional pages as needed. With an Admin API key in `ANTHROPIC_API_KEY`, call the Rate Limits API through `client.organization.workspaces.rate_limits.list`, passing the workspace ID first and `include_inherited=True`. Read `entry.group.type` and `entry.models` for the group, then `limit.type`, `limit.value` and `limit.source.type` from `entry.limits`.

```python
client = anthropic.Anthropic()

for entry in client.organization.workspaces.rate_limits.list(
    "wrkspc_01JwQvzr7rXLA5AGx3HKfFUJ",
    include_inherited=True,
):
    print(entry.group.type, entry.models)
    for limit in entry.limits:
        print(limit.type, limit.value, limit.source.type)
```